Control-keyed placeholders, used for decision-table rows 9, 11, and 15 of the Compliance API's daily Security posture check, are stand-in records for what the stored Activity Feed activities or the endpoint response lack. As long as one is unresolved, you raise no more flags for its control. Any one of three events resolves it: a newer activity arrives for the control, the attestation shows in the response, or two runs in a row fit a different row of the table.